**Adding Kotlin code intelligence, refactoring and analysis to Claude Code**

A developer who wants Claude Code to have code intelligence, refactoring and analysis for Kotlin can get all three from a language server plugin. The Claude plugin marketplace carries one for this purpose, which works on Kotlin source and script files. It appears in the marketplace under the name Kotlin LSP.